A coding agent kicks off a build that will need several minutes, and its developer wants Claude to stay productive in the meantime. On the Claude Messages API, the application can acknowledge the tool call immediately and deliver the build's actual result in a later message, whenever it becomes available. Claude continues working between those two moments. This ability to respond now and supply the outcome afterward is called async tools.